**`Retry-After` and failed exchanges in Claude Tag**

`Retry-After` is the header your token endpoint can use to make Claude wait longer before trying a token exchange again in a Claude Tag authorization server connection. It has this effect on a `429` or `503` response. Without it, the default applies: after a refusal or any other failed exchange, the request from the agent (Claude's identity in one Slack channel) fails with an error, and Claude holds off on another exchange for a few seconds.